**Our org has Legacy ZDR. I figured I have to create a workspace first and attach our S3 bucket afterward. Is that right?**

You can do both in one step. Send the `inference_data_privacy` settings that you'd use for an attach in an Admin API Create Workspace request: `safeguards_storage` of type `external` with your `external_storage_id`, and `human_review` of type `disabled`. The field is `inferenceDataPrivacy` in the Java and PHP SDKs and `InferenceDataPrivacy` in C# and Go.

The resulting workspace uses Enterprise Frontier Safeguards (EFS, in beta), even when the organization has Legacy Zero Data Retention (ZDR). Creating it this way doesn't remove the delay, though: the attach to your customer-owned bucket still doesn't take effect right away.